**I've been reading about Ralph Loop, and I'm guessing each round starts from a clean slate, with the earlier edits thrown away. Is that how it works?**

No, the earlier work is kept. The Ralph Loop plugin, listed in the Claude plugin marketplace, preserves all file modifications and the git history from one iteration to the next. What repeats is the prompt. The plugin uses a stop hook, which intercepts the session's exit. When the session would end, the hook catches it and the plugin automatically feeds your prompt back to Claude. Claude therefore receives the same instructions again, but it meets them in a project that already contains the changed files and git history left by previous iterations.